Two long-running report jobs overwrote each other on Mei's Model Context Protocol (MCP) server. Both came from a client that labels its jobs with a numeric counter, which restarts at 1 after every reboot.

The task ID rules in SEP-1686 (Tasks, created 2025-10-20) address both flaws. A task wraps a request so that its state and result can be fetched later, and the sender generates its ID. The ID must be a string, such as `"786512e2-9e0d-44bd-8f29-789f320fe840"`, so a bare number is invalid. It should also be unique across all tasks that the receiver controls. Mei's server, as the receiver, may validate that an ID arriving in `_meta` is not already associated with one of its tasks; that check is optional.

These rules describe the experimental feature in the `2025-11-25` specification. SEP-1686 is kept as history, and the draft specification relocates tasks to the `io.modelcontextprotocol/tasks` extension (SEP-2663).